**What does the Plugin shares response look like?**

*Writing a parser. What fields should I expect?*

List Plugin Shares (`GET /v1/organizations/plugins/{plugin_id}/shares`, Claude Plugins API, Claude Enterprise only) returns two top-level fields: `data`, an array of PluginShare objects, and `next_page`, a pagination token or null. Each PluginShare has four fields. `type` is always `plugin_share`, `granted_at` is a date-time string, `plugin_id` is the Plugin's ID, and `target` says who the Plugin is shared with.

```json
{
  "data": [
    {
      "granted_at": "2026-03-14T09:26:53.589793Z",
      "plugin_id": "plugin_01JyHfbRkZvD1gW7oTqXc3Ne",
      "target": {
        "type": "organization"
      },
      "type": "plugin_share"
    }
  ],
  "next_page": "page_MjAyNi0wOS0xNlQxNDowNTowOVo"
}
```